**Is there anything from Anthropic that helps me teach other teachers about AI, not just learn it myself?**

Yes. AI Fluency for pK-12 Train the Trainer is a Claude Academy course built for that job. It equips educators to facilitate their own AI fluency session for colleagues. The course takes the foundation from an earlier course, AI Fluency for pK-12 Educators, and turns it outward: where that main course develops your own practice, Train the Trainer sets you up to lead a room of fellow teachers through the same journey. It assumes that you have already built your own fluency, so take AI Fluency for pK-12 Educators first if you haven't yet.